A multi-user writing coach reaches Claude through a platform where server-side refusal fallback isn't documented, meaning anywhere other than the Claude API and Claude Models on Google Cloud (Anthropic managed). The developer wants declined requests handed to a backup model, with tracking kept separate for each chat.

The Anthropic C# SDK supplies `BetaRefusalFallbackHandler` in the `Anthropic.Helpers` namespace. It goes in `Handlers` on the platform's client, illustrated here with `AnthropicClient`. Per-conversation state comes from `BetaFallbackState.Create()`, and a `using` block around `Use()` scopes it:

```csharp
var client = new AnthropicClient {
    Handlers = [new BetaRefusalFallbackHandler { Fallbacks = [new("claude-opus-4-8")] }]
};

var fallbackState = BetaFallbackState.Create();
using (fallbackState.Use())
{
    // send this conversation's request
}
```

The writing coach creates one state object per chat and enters its scope when sending that chat's requests.